A lawyer who selects trademark as the only practice area never sees the patent, copyright or OSS (open source) interviews during setup. The same selection decides which skills turn on: `/oss` goes with open source, `/takedown` with copyright, `/fto` and `/infringe` with patent, and `/clearance` and `/cd` with trademark. This mapping from chosen IP areas to active skills is set by the `cold-start-interview` skill of the ip-legal plugin in Anthropic's claude-for-legal repository.